**First time publishing a Rust crate to the MCP Registry. Where in the README should the ownership line go so it doesn't look weird?**

The recommended pattern is a simple bullet in the README's Links section:

```markdown
- MCP Registry name: `mcp-name: io.github.username/widget-mcp`
```

The MCP Registry, currently in preview, verifies that you own a Cargo package by finding this `mcp-name:` string in the README as crates.io renders it. Replace `io.github.username/widget-mcp` with the server name from your `server.json`, since the two must match. Resist the urge to tuck it into an HTML comment for tidiness: crates.io strips comments, so the line needs to stay visible.